A script that disconnects customers in bulk has always worked for a logistics email-triage product, but it can't help now that the account it ran as was archived. The developer needs a plan for getting every freight company paying again.

Under Linked billing (beta, Claude API), the archived account was the operator service account, the one that bills linked customers. Two constraints shape the recovery.

First, people are involved. At each customer, someone with the Admin or Billing role has to link again, so the developer should agree on a time with them before starting.

Second, unlinking comes first and must happen in the Claude Console, for each linked customer. The unlink endpoint can't do it because it needs the archived account. After that, the developer creates and selects a new operator service account, and customers link again with their existing user profiles.